**Two credentials for the same MCP server**

More than one credential can target a single MCP server in Claude Managed Agents. It might be a duplicate within a vault, or a match spread over multiple vaults referenced at session creation. The general rules for MCP credentials decide both situations, with no separate set for grants that identify the agent itself. Those common rules cover credentials of type `wag`, which configure workload authorization grants (in beta).